# Questions and answers on the "DOCX Library Tutorial" in Anthropic's Resume Generator demo

The tutorial is the file `docx-js.md` in the demo's docx skill, in the `claude-agent-sdk-demos` repository. It covers `docx`, a library for generating Word files from JavaScript or TypeScript.

**Does the library need installing?**
The tutorial takes for granted that `docx` is already present as a global install. Where it is not, the command is `npm install -g docx`.

**Where do the classes come from?**
They are destructured from `require('docx')`. The tutorial's import list includes `Document`, `Packer`, `Paragraph`, `TextRun`, `Table`, `ImageRun`, `Header`, `Footer`, `AlignmentType` and `HeadingLevel`, among others.

**Which fonts does it recommend?**
It lists three pairings. Arial for headers and body alike is the most universally supported, and it is described as clean and professional. Times New Roman headers over an Arial body set classic serif headers against a modern sans-serif body. Georgia headers with a Verdana body are optimized for screen reading.

**Should formatting be repeated on each element?**
The tutorial prefers custom styles to inline formatting, and its reason is consistency. A custom style is a named set of formatting with an ID of the author's own choosing.

**How do paragraph and character styles differ?**
A paragraph style is defined in `styles.paragraphStyles` and attached to a `Paragraph`, for example with `style: "myStyle"`. A character style is defined in `styles.characterStyles` and attached to a `TextRun`, so it can affect part of a paragraph:

```javascript
characterStyles: [{ id: "myCharStyle", name: "My Char Style",
  run: { color: "FF0000", bold: true, underline: { type: UnderlineType.SINGLE } } }]

new Paragraph({ children: [
  new TextRun("Normal with "),
  new TextRun({ text: "custom char style", style: "myCharStyle" })
]})
```